An internal MCP server at a ski resort reports lift status, and the resort's developer connected it to claude.ai through a Claude Enterprise MCP tunnel on Kubernetes. Her acceptance test so far is a pair of checks: the gateway pods are Ready, and the tunnel client's log contains `relay authenticated`. She wants to know whether anything could still be broken.

Two things could be. The `relay authenticated` line shows that Anthropic accepted the connect token, and Ready pods show that the stack is running. Neither proves that the tunnel domain or the server certificate is correct. Only a real tool call through a connector proves that.

She should have a member of the organization sign in to the connector and ask Claude to use a lift-status tool. Within 2 minutes, she looks in the `mcp-proxy` log for a `request completed` line with status `200` or `202`.